A data engineer expects her agent's migration job to take most of an afternoon. She wants to log in partway through to see what the agent has produced, and she may need to stop for the evening without losing any progress.

Daytona, a supported provider for self-hosted sandboxes in Claude Managed Agents (public beta as of May 19, 2026), matches this pattern. Anthropic's announcement describes Daytona sandboxes as full composable computers that are long-running and stateful. The same primitive runs a quick burst or an agent that works for hours. While a session runs, the sandbox stays accessible over SSH or through an authenticated preview URL, which gives her two ways to look in. It can also be paused and restored with full state preserved, which covers the overnight stop.